Your egress proxy or firewall log is the tool for checking the outbound traffic of a self-hosted Claude Managed Agents server. The server connects only to a fixed set of destination types, such as its inference provider, its database, allowed MCP servers and allowed Git hosts. Write down which hosts your deployment uses for those destinations, then search the log for any host that is not among them.